Create the `/workspace` directory first if you plan to use it as the working directory of a self-hosted sandbox worker in Claude Managed Agents (beta). It needs to be in place ahead of the worker's start. With `EnvironmentWorker`, the SDK worker, the Python SDK takes that path through the `workdir` argument, written as follows:

```python
workdir="/workspace"
```